**We're building Q&A over meeting transcripts, and I'd love each speaker turn to be citable on its own. Splitting by sentence doesn't match how the material is laid out. Is there a better option?**

Use a custom content document. In the Claude API citations feature, this type is the best choice for lists, transcripts, special formatting, or more granular citations. Plain text and PDF documents are chunked by sentence, but custom content gets no additional chunking: each text block you provide is one chunk. Citations point to 0-indexed block indices.

Put one speaker turn in each block:

```json
{
  "type": "document",
  "source": {
    "type": "content",
    "content": [
      { "type": "text", "text": "Ana: The launch moves to May." },
      { "type": "text", "text": "Ben: I'll update the schedule." }
    ]
  },
  "citations": { "enabled": true }
}
```

Ana's turn is block 0 and Ben's is block 1.